Before his team adopts any new tool, a procurement manager records who actually built it. An analyst has asked for a Claude marketplace plugin that carries the S&P name, and the manager needs to fill in the builder's name on his form.

The plugin is S&P - Deterministic Retrieval, and its builder is Kensho. The marketplace listing describes Kensho as S&P Global's AI innovation engine, so that description is the listing's own account of how the two names are connected. The manager can therefore write Kensho as the builder and S&P Global as the company whose data the plugin delivers. The plugin itself gives LLMs and agent-based systems structured, API-driven access to that data.